# Briefing: true and observed effects in the Clinical Trial Forecast report

**Subject.** The `sim_finalize.md` prompt of Anthropic's Clinical Trial Forecast skill (`anthropics/life-sciences` on GitHub) has Claude document an accepted trial simulation, and it keeps the true effect sampled by the model apart from the effect that a simulated trial observes.

**Definitions.** The winner's-curse gap is the observed effect conditional on success minus the true median effect. The most likely observed outcome band is the central 50% of the observed effect over all simulations.

**Architecture.** In `flow.json`, winner's-curse/shrinkage is one of the opening epistemic draws, along with the phase 2 estimate and its sampling error, phase 2→3 retention/attenuation, control-arm rate, co-primary translation and correlation, between-trial shock and population/regimen penalties. The trial realisation, analysis, program-level combination, operational failure modes and outputs follow.

**Statistics.** `summary_stats.json` reports the true placebo-adjusted effect for each primary or co-primary endpoint as a median and 95% interval, and the observed effect conditional on success as a median and 90% interval. It also gives P(true effect > 0), P(true effect < half the phase 2 estimate) and, if known, the probability that the true effect falls below the effect the sample size was powered for.

**Figures.** `winners_curse.png` overlays the true-effect distribution from all iterations with the observed effect conditional on success and annotates the gap between medians. `effect_waterfall.png`, the report's opening figure, moves from the reported phase 2 effect through the applied adjustments in model order to the median true phase 3 effect, then to the success-conditional observed effect. Its bars use model medians so that they sum to the true-effect median, with one bar per separate parameter and none for a mechanism priced inside another. The detectable difference and the 80%-joint-win threshold appear as horizontal lines.